**Q: The infringer looks like a tiny shop. Surely the ip-legal cease-desist skill only researches the other side when it's a big company?**

It researches every recipient. Step 5.5 of send mode in the `/ip-legal:cease-desist` skill, part of Anthropic's claude-for-legal repository, labels counterparty diligence a required precondition and says it is not conditional on "if the counterparty looks big." The skill's reasoning is that every cease-and-desist assertion carries declaratory-judgment (DJ), fee-shifting and bad-faith exposure, calibrated to who the recipient is. So the skill does not draft the letter until the user has seen the diligence results and confirmed that they still want to go ahead against this counterparty.